A school district's bus routing tool has helper agents check route files for errors. They reply in long paragraphs, so the dispatcher's screen cannot rank problems or show how any was confirmed.

Anthropic's orchestration mode example for the Claude API (Python, `claude-opus-5-6`) gives subagents a custom `report_findings` tool so that results arrive as structured JSON. Its description tells a subagent to call it exactly once, when the investigation is done, and the call ends the task. Two inputs are required: `summary`, two or three sentences of synthesis, and `findings`, an array. Each finding requires a one-sentence `claim`, `evidence` of how it was verified (file, line or command output), and a `severity` of `high`, `medium`, `low` or `info`:

```json
{
  "summary": "Route 7 has one error. Its other stops look consistent.",
  "findings": [
    {"claim": "Stop 12 appears twice.", "evidence": "route7.csv, lines 14 and 22", "severity": "medium"}
  ]
}
```